**Q: Can claude.ai use the same local process as Claude Code when I run the Managed Agents TypeScript MCP server?**

No, the two connect through different transports and entrypoints. In the `managed-agents/mcp-server-typescript` quickstart of anthropics/claude-quickstarts, Claude Desktop and Claude Code connect over stdio to a local process, whose entrypoint is `src/server.ts`. claude.ai connects as a custom connector over Streamable HTTP, which takes a deployed URL and a bearer token, and its entrypoint is `src/server-http.ts`. The tool handlers behind the two entrypoints are the same, so both kinds of client work with the same nine tools for driving Claude Managed Agents.